**Test plan: the Cancel button in a Managed Agents app**

The button under test sends a `user.interrupt` event to a Claude Managed Agents session through the TypeScript SDK's beta namespace:

```ts
await client.beta.sessions.events.send(sessionId, {
  events: [{ type: 'user.interrupt' }],
});
```

**Case 1: agent running, messages pending.** Queue two user messages, then press Cancel. Expect the interrupt to go ahead of both messages and the session to become `idle`.

**Case 2: labelling the turn.** Compare a cancelled turn with one that finished by itself. Both end with `stop_reason: end_turn`, since no stop reason is reserved for interruptions. The app passes only if it shows "Cancelled" from its own record that it sent the interrupt, and not from `stop_reason`.

**Case 3: outcome active.** Start an outcome, the rubric-graded iterate loop begun with `user.define_outcome`, and cancel during it. Expect `span.outcome_evaluation_end.result: "interrupted"`.

**Case 4: paused at budget.** Let the session reach `budget_reached` and press Cancel. The request is accepted but ignored. The event is never persisted, the session stays as it was, and an active outcome is not marked as interrupted.

**Case 5: already idle.** Press Cancel after a turn has ended. Nothing should happen, because an interrupt against an `idle` session is normally a no-op.

**Case 6: self-hosted worker failure.** On a self-hosted environment, have the worker fail the work item it claimed, for instance through a memory-store mount error. The session sits `idle` with `stop_reason: requires_action` and shows no error event. Here Cancel has a real effect: the work is re-queued for the next worker claim.